**Groups provisioned by an identity provider cannot be deleted over the API while a directory is connected**

In a Claude Enterprise organization with a connected directory, a cleanup script cannot remove every RBAC Group through the Claude API. Any group that an identity provider provisioned is excluded for as long as the directory stays connected. These groups are recognizable by their source type, `"scim"`. The operation that this limit applies to is Delete RBAC Group, part of the Enterprise-only RBAC Groups API.